Token Weather is a Claude Code mod kept in the GitHub repository anthropics/claude-code-playground, in the folder `claude-code/mods/token-weather`. A mod is a plugin with a hooks module that can change what Claude Code does and draw its own UI. This one draws a live forecast of the context window in the band above the prompt. It is the smallest of the repository's three mods, consisting of one hooks module that reads real usage figures and draws one line of UI. The repository shares it as-is, and it is not an official Anthropic product.